**Updating workspace rate limits and testing telemetry destinations from C#**

An administrator who needs to update a workspace's rate limits from C# uses the Admin API, and the Anthropic C# SDK gained that ability on 2026-10-20 with release 12.59.0. Working with telemetry destinations through the Admin API was possible somewhat earlier. Release 12.56.0 on 2026-10-14 brought those destinations along with a telemetry destination test endpoint.